**Setting how hard Claude works per inference call on Bedrock**

Five levels control how much work Claude puts into each inference call of a Managed Agents agent on Amazon Bedrock: `low`, `medium`, `high`, `xhigh` and `max`. In the Anthropic Terraform provider each level is a nested attribute with no fields, written as an empty object. Choosing none leaves the agent on the model's default level, provided the model has a default. The setting is the optional `effort` attribute in the `model` block of `anthropic_beta_bedrock_agent`.

```terraform
model = {
  id     = "us.anthropic.claude-sonnet-5-5"
  effort = { low = {} }
}
```